Web search and file attachment are the two fallbacks when Claude can't open a link given in a claude.ai chat. Take a user who pastes https://www.anthropic.com/legal/privacy and asks Claude to read Anthropic's privacy policy. If the link does not open, the user can turn on web search. The alternative is to attach the document to the chat and ask the questions about that copy.